**How do I switch on cache diagnostics for the Claude API, and what goes in the first call when there's no earlier response?**

Cache diagnostics compares consecutive requests server-side, so you don't have to log and diff payloads yourself. It is opt-in and exists only on some platforms, so confirm that yours has it. Add a `diagnostics` object to every request. The first one uses `null`:

```json
"diagnostics": {"previous_message_id": null}
```

Each later request passes the `id` of the response just before it:

```json
"diagnostics": {"previous_message_id": "<previous response id>"}
```

Don't skip requests. If one omits the object, the next typically returns `previous_message_not_found`, which means no comparison was made. On later turns, `diagnostics.cache_miss_reason.type` names where the two requests diverged.